A freelance consultant, Inês, builds plugin collections for her clients. She has her own organization in the Claude Console and plans to test each zipped collection from there before handing it over.

That plan does not work. The tool she has in mind is Validate Plugin Marketplace Archive (`POST /v1/organizations/plugin_marketplaces/validate_archive`), which checks whether a zipped plugin marketplace would synchronize into claude.ai. It belongs to the Plugins API, and the Plugins API is available to Claude Enterprise organizations only. Two kinds of organization are excluded: Claude Platform (Claude Console) organizations, like hers, and organizations with HIPAA readiness enabled.

The check has to run under a client's Claude Enterprise organization that does not have HIPAA readiness enabled, authenticated with an Admin API key that carries the `read:plugins` or `write:plugins` scope.